**Three ways to observe a tab: `screenshot`, `read_network` and `read_page`**

Among the browser tools defined by the Claude Messages API, three report on a tab from different angles.

| Tool | Input type | What it does |
|---|---|---|
| `screenshot` | `BrowserScreenshotInput` | Captures the current browser viewport |
| `read_network` | `BrowserReadNetworkInput` | Returns recorded network requests, one line per entry |
| `read_page` | `BrowserReadPageInput` | Returns a structured accessibility tree |

`screenshot` and `read_network` have the same input. Each takes one optional field, `tab_id`, a string or null that names the tab to act on. If the field is omitted, the call applies to the active tab.

They differ in the time that they cover. A screenshot captures the viewport as it currently is. `read_network` reports over an interval: it returns the requests recorded since the driver attached to the tab and since the last read. For each request it gives the method, URL, status, MIME type and timing. If the tab predates the attach, an empty result does not mean that there was no traffic.

`read_page` covers structure. Its tree describes either the whole page or the subtree rooted at the element given in `ref`. The elements are labeled with references like [ref_7], which later actions can use as their targets.